# Four Enforcement Levels Compared: the claude-code-action Code of Conduct

When community leaders of Anthropic's GitHub repository anthropics/claude-code-action deem an action a violation of its Code of Conduct, they follow the Community Impact Guidelines to determine the consequence. The guidelines have four numbered levels, each pairing a community impact (the kind of violation) with a consequence.

| Level | Community impact | Consequence |
|---|---|---|
| 1. Correction | Inappropriate language, or other behavior deemed unprofessional or unwelcome | A private, written warning from community leaders that clarifies the violation and explains why the behavior was inappropriate; a public apology may be requested |
| 2. Warning | A violation through a single incident or series of actions | A warning with consequences for continued behavior, and no interaction with the people involved for a specified period |
| 3. Temporary Ban | A serious violation of community standards, including sustained inappropriate behavior | A ban on any interaction or public communication with the community for a specified period |
| 4. Permanent Ban | A pattern of violation, including sustained inappropriate behavior, harassment of an individual, or aggression toward or disparagement of classes of individuals | A permanent ban from any sort of public interaction within the community |

Levels 2 and 3 share a no-contact rule, and in both it extends to unsolicited interaction with those enforcing the code. At the Warning level the rule is spelled out as covering community spaces as well as external channels like social media. During a Temporary Ban, it covers both public and private interaction with the people involved.

The two middle levels differ in what breaking their terms can bring. Violating a Warning's terms may lead to a temporary or permanent ban, while violating a Temporary Ban's terms may lead to a permanent one.